Anthropic's text watermark, the mark on text from supported Claude models, requires no change to Claude API requests or to response handling. One caveat concerns developers who rely on the watermark and set the sampling parameters `temperature`, `top_p`, or `top_k`. On Claude Opus 4.6, Claude Sonnet 4.6, Claude Opus 4.5, Claude Sonnet 4.5, Claude Haiku 4.5, and Claude Opus 3 (model access on request), a non-default value for any of them means the output might not carry the watermark.